A web page, document or message displayed on a desktop can attempt to redirect an agent, for example toward typing in the wrong window or setting off an action with real consequences. The risk exists because screen content steers the model that operates the desktop. Three precautions address it on any machine that is not disposable: isolating the desktop, putting consequential actions behind an approval callback named `confirm`, and handling everything on screen as untrusted. They apply to drivers written for the Anthropic Python SDK's beta computer toolset, `computer_toolset_20260801`.